# Design note: a rule-checking service on Claude Sonnet 5.5

**Task.** The service sends Claude Sonnet 5.5 a document and a rule through the Claude API and receives a JSON verdict. No tools are involved, and each verdict takes a few reasoning steps. The format comes from structured outputs, so the response text is schema-conforming JSON.

**Rejected: `between_tools`.** This thinking type removes up-front thinking. In a tool-free request, Claude Sonnet 5.5 then answers with no thinking at all, scores lower on multistep problems and gains nothing from a think-first prompt line.

**Rejected: two requests.** One call could produce the answer and a second could format it. Testing showed high answer accuracy and high JSON compliance for this split, but cost and latency were very high.

**Chosen: adaptive thinking at `high` effort.** The system prompt ends with:

```text
Think the problem through before you answer.
```

At `high`, that line lifts accuracy close to the `xhigh` level for a modest rise in output tokens. The same line at `low` or `medium` helps without reaching `high` accuracy, and it adds more tokens there.

**Fallback: `xhigh`.** Under adaptive thinking it delivers the best accuracy on this kind of task with no extra line, in exchange for more output tokens than `high`.

**Failure handling.** With structured outputs, Claude Sonnet 5.5 at `low` or `medium` occasionally thinks all the way to `max_tokens`; from `high` upward that almost never happens. The service still discards and retries any response with `stop_reason: "max_tokens"`, valid JSON or not. The limit is sized to fit the thinking and the JSON, and capped at what one attempt is allowed to cost.